A team that wants to assess whether its multi-agent system should become a single agent loop can rehearse the process on a mock system first and only afterward turn to its real agent. That demo is part of a guided workflow linking four Claude API skills, invoked under `/claude-api` as `build-eval`, `prompt-audit`, `hillclimb` and `cost-optimize`. The workflow, which covers both the assessment and the move itself, is Anthropic's migration kit for folding subagents into the main agent loop.